**Side by side: the allowlist entry and the harness-integrity gate**

Two mechanisms touch the eval runner in `/claude-api hillclimb`, the loop that edits a Claude-powered app and re-scores it against a fixed eval. They do different jobs.

| | Session allowlist entry | Harness-integrity gate |
|---|---|---|
| What it is | The user's permission for the runner command | A hash check in the eval scaffold's runner |
| Role | The security boundary of the loop | A change detector layered on top |
| Reach | Should be the one runner command | The runner's own file, any lockfile beside it or in the directory it is run from, and the files in `_state.json.harness_paths` |
| User's part | Allows the exact command for the session | Reads the diff and runs `--approve-harness` |

**What the gate does well.** When a round edits a listed harness file, the next run stops. The origin of the edit makes no difference: a slip while changing nearby code and a deliberate proposal from the analyzer subagent are caught alike. The runner exits with code 2, meaning that the current hash no longer matches the one last recorded with `--approve-harness`. It stays blocked until the user has seen the diff and agreed to it. That flag belongs to the user, and a round running unattended must never pass it.

**What the gate does not see.** The contents of `node_modules/`, the interpreter version, SDK versions and every file absent from `harness_paths` fall outside the hash and can change with no exit code 2.

**Why it is not a second boundary.** An agent that can already write anywhere the user can is not stopped by the gate. The scope of the allowlist entry is what limits such an agent, so the entry stays as narrow as a single command.